`actor.name` and `actor.email_address` are fields in the rows that a Claude apps gateway returns from `GET /v1/organizations/spend_limits/effective`. They show a developer's display name and email address as the gateway last saw them. Both stay `null` until that principal sends a first inference request through the gateway. The gateway keeps no user directory of its own, so its only source for these values is each user's own session JWT, the token that accompanies their session.